**`PostgresSessionStore` retention**

`PostgresSessionStore`, the Postgres reference adapter for storing session transcripts in the Claude Agent SDK for Python, never deletes rows on its own. Expiring transcripts according to your compliance requirements is a job you add yourself, in one of two ways. The first is a scheduled delete against the `mtime` column, which holds epoch milliseconds:

```sql
DELETE FROM claude_session_store WHERE mtime < $cutoff
```

The second is to partition the `claude_session_store` table by `mtime`. The adapter is example code and is not maintained as production code.